Beta or Available: the label on Claude's prompt caching follows the API that a developer calls. Through Managed Agents the feature is in Beta, while through the Messages API it is Available, and neither status is limited to particular models. A project that caches prompt prefixes in both APIs therefore relies on one beta integration and one that is not in beta. The platforms where this pair of statuses applies are Claude Platform on AWS, Claude Models on Google Cloud (Anthropic managed), and the Claude API.